**Warning readers that a prior authorization audit report is a draft**

Anyone opening the audit report should learn three limits before reading further. The coverage policies applied are Medicare LCDs/NCDs and nothing else; for a commercial or Medicare Advantage plan, the payer's own policies were not applied; and a human clinical review is needed before any decision becomes final. Anthropic's Prior Authorization Review skill, in the anthropics/healthcare repository, makes Claude state all three in a mandatory header placed first in the audit justification document, under the line "AI-ASSISTED DRAFT - REVIEW REQUIRED".